**`--print-handoff` and remote browsers**

The MCP Inspector's `--print-handoff` flag prints a `portForwardCmd` for the web Inspector's ports. It helps when the browser runs on a different machine from the Inspector CLI or TUI. Their OAuth callback must bind a loopback host, which leaves two options in that setup: forward the callback port to the browser's machine, or complete the login in a web Inspector instead. The printed command supports the second option.